Failure classes, the recurring kinds of incident a team faces, are proposed by clustering past resolved incidents and then corrected by a person in Anthropic's On-Call Kit. The fictional web-shop run ended with `card-declines`, `webhook-lag` and `checkout-latency` after its reviewer combined classes with a common upstream cause and removed one that could not happen again. Incidents matching nothing stayed uncategorized, and a set of holdouts was kept untouched for later replay in Phase 3. This step is Phase 1, named Mine.